**Letting the main agent delegate to a sub-agent**

Delegation in the Claude Agent SDK for Python runs through the `Task` tool, which spawns the sub-agents that work for the main agent. For that reason, Anthropic's workshop configuration for the SDK allows `"Task"` together with a custom tool, writing `allowed_tools=["mcp__myserver__tool_name", "Task"]`. The workers themselves are registered by name, each as an `AgentDefinition`, in the `agents` field of `ClaudeAgentOptions`.

```python
options = ClaudeAgentOptions(
    mcp_servers={"myserver": my_server},
    agents={"researcher": researcher},
    allowed_tools=["mcp__myserver__tool_name", "Task"],
)
```